iOS 27, iPadOS 27, macOS 27, visionOS 27, and watchOS 27 are the platforms Anthropic lists for calling Claude through Apple's `LanguageModelSession` API. The component that works on these five systems is the Swift package that adds Claude to Apple's Foundation Models framework, which was in beta as of its June 9, 2026 announcement.